**Which sessions follow an organization's device-level Claude Code configuration**

Whether a session follows an organization's file-based Claude Code configuration depends on where the session runs. If it runs on a device that has the file, the configuration applies, and that covers local Cowork tasks too. If it runs somewhere without the file, the configuration has no effect on it. The file in question is `managed-settings.json`, so settings placed in it, such as `model`, don't reach sessions beyond that device.